# Troubleshooting: marketplace activities that look incomplete in the Compliance API

These entries concern activities returned by `GET /v1/compliance/activities` for organization marketplaces.

**A `marketplace_updated` activity has an empty `updates` array.**
No data is missing. The activity says that an admin updated the marketplace named in `marketplace_id`, and `updates` lists only changes to recorded settings. A sync is one example of an update that changes none, so it leaves the array empty. The array is also optional, so parsing code should tolerate its absence.

**An entry in `updates` has a blank value.**
Every entry holds `type`, `previous_value` and `current_value`, and blanks carry meaning. A blank `previous_value` shows that the setting had not been set before the change. A blank `current_value` shows that the setting is no longer set. The `type` names the setting, and is either `default_installation_preference` or `unspecified`.

**GitHub webhook changes don't show up among the setting types in `updates`.**
They have activity types of their own. Look for `marketplace_webhook_provisioned`, which records an admin provisioning a GitHub push webhook for a marketplace, and `marketplace_webhook_deleted`, which records an admin removing it:

```
GET /v1/compliance/activities?activity_types[]=marketplace_webhook_provisioned&activity_types[]=marketplace_webhook_deleted
```

**The webhook ID is missing.**
The field `github_webhook_id` is the number that GitHub assigned to the webhook, as returned by its hooks API. It is defined on the provisioning activity, where it is optional and can be `null`. The deletion activity has no such field. Both activities carry `marketplace_id`, which is the field to use for pairing them.